To work with scvi-tools in Jupyter, the environment has to be registered as a kernel. Running `pip install ipykernel` and then `python -m ipykernel install --user --name scvi-env --display-name "scvi-tools"` does this, giving the `scvi-env` kernel the display name "scvi-tools". Interactive plots need two more packages, added with `pip install matplotlib seaborn`. The steps appear in `environment_setup.md`, a reference file of the scvi-tools skill in Anthropic's Bio-Research plugin.